**As Lead of an MCP group, am I supposed to write every agenda, take all the notes and chair every discussion myself?**

You aren't expected to do it alone. SEP-2149 (Final, created 2025-01-15), which sets governance rules for Model Context Protocol Working Groups and Interest Groups, says Leads should actively bring WG Members and Participants into operational duties. It names preparing agendas, taking meeting notes and facilitating discussions as examples.

A WG Member is a sustained contributor with demonstrated expertise in the group, and a Participant is an active contributor to its discussions. You could ask a Participant to take notes at one meeting and a WG Member to facilitate a topic at the next. As Lead you remain responsible for making sure notes are published within 48 hours.